"Where do I type the word that makes tool calls wait for a yes?" asks a developer building a code helper for a car rental fleet system. She has been looking for a string field in the Go structs.

In the Go SDK for Claude Managed Agents, the permission policy is picked through a union, a struct in which one `Of...` variant is set. The union is `anthropic.BetaManagedAgentsAgentToolsetDefaultConfigParamsPermissionPolicyUnion`, and it goes in the `PermissionPolicy` field of the toolset's `DefaultConfig`. Setting `OfAuto` to an empty struct selects the `auto` policy, which needs Go SDK 1.72.0 or later:

```go
DefaultConfig: anthropic.BetaManagedAgentsAgentToolsetDefaultConfigParams{
    PermissionPolicy: anthropic.BetaManagedAgentsAgentToolsetDefaultConfigParamsPermissionPolicyUnion{
        OfAuto: &anthropic.BetaManagedAgentsAutoPolicyParam{},
    },
},
```

With `auto` in place, a call can pause for approval, and her event loop answers it. Unattended runs should answer `deny`, and no run should answer `allow` to everything.